`code_execution_20260120` is the earliest code execution tool version that the Claude API accepts alongside the `_20260209` and later versions of web search and web fetch; older ones are rejected. Including it is optional. Those web tool versions use code execution internally to apply dynamic filters to results, and when dynamic filtering runs, the API provisions code execution for the request automatically. Both tools share a single execution container.